**Q: Another participant starts presenting their screen in my Zoom Video SDK for Web app. How do I show it on my side, and how do I know when it's over?**

Listen for `active-share-change`. When `payload.state` is 'Active', wait briefly so that the DOM element exists (100 ms in the partner-built Zoom plugin's example), then call `stream.startShareView(element, payload.userId)`. The element is a video element if `stream.isStartShareScreenWithVideoElement()` is true and a canvas otherwise. When the state is 'Inactive', call `stream.stopShareView()`.

```typescript
client.on('active-share-change', async (payload) => {
  const stream = client.getMediaStream();
  if (payload.state === 'Active') {
    await new Promise(resolve => setTimeout(resolve, 100));
    if (stream.isStartShareScreenWithVideoElement()) {
      const video = document.getElementById('share-video');
      await stream.startShareView(video as unknown as HTMLCanvasElement, payload.userId);
    } else {
      const canvas = document.getElementById('share-canvas');
      await stream.startShareView(canvas, payload.userId);
    }
  } else if (payload.state === 'Inactive') {
    await stream.stopShareView();
  }
});
```